A manufacturer who wants Claude to read data held in an MRPeasy ERP (enterprise resource planning) account, without writing anything back to it, can add a plugin for that purpose from the Claude plugin marketplace. It reaches the account by way of the MCP (Model Context Protocol) server that belongs to MRPeasy, and its access is limited to reading. The plugin is listed under the name MRPeasy.